Worried about runaway sessions, the author of a telescope observation planner appends "tokens remaining" after each tool result. Amateur astronomers can type while Claude Sonnet 5.5 checks sky charts, and lately the model has been flagging their messages as suspicious.

The homemade countdown can cause this. It puts text right after tool results on every tool call, and Claude Sonnet 5.5 is trained to resist prompt injection, malicious instructions arriving in that kind of content. In interactive sessions where users can type mid-turn, a token or budget countdown added by the application after tool results should be left out.

Task budgets, in beta on Claude Platform, add a similar countdown and haven't been seen to cause the misread. If the planner adopts a task budget and the misread still appears, the next step is to try the session without one.